**Q: My review will run for months and I keep finding new papers. I assume I'll have to upload the whole stack again each time I want Claude's literature map updated?**

That isn't necessary. Ask Claude to turn the inline literature map into an artifact, which keeps the map live for iterating across the review. When you find another paper next week, you add it and have the map redrawn without re-uploading the rest. The map in question is the one Claude draws in the conversation, with papers clustered by claim and tension lines where camps disagree. It becomes an artifact when you ask, so make the request if you plan to keep working on it.